**I'm generating book-length reports, and I assumed that meant rewriting everything against `client.Beta.Messages`. How much C# do I have to change for 128k tokens of output?**

Less than you expect, because the beta namespace isn't involved. On Claude 4+ models, 128k output is native. You keep the regular `client.Messages` path in the Anthropic C# SDK, and you don't send any `output-128k-*` beta header.

Two things are required. First, raise the output limit on the request:

```csharp
MaxTokens = 128000,
```

Second, send that request through the SDK's streaming path. Your existing non-beta types from `Anthropic.Models.Messages`, such as `MessageCreateParams`, stay as they are.